In a pull request for a gym's workout-planning app, normal Claude calls live in one module and the retry-after-refusal call lives in another. The reviewer asks what each call needs so the retry isn't charged for caching the conversation again.

The feature involved is fallback credit, which is in beta. A refusal returns a token, and a retry on another model that sends it pays the cache-read price for what the first model had read from cache. The `fallback-credit-2026-07-01` beta belongs on the original request and on the retry, so both modules need it. Routing both through one Python SDK helper guarantees that:

```python
def send(model, messages, token=None):
    return client.beta.messages.create(
        model=model,
        max_tokens=1024,
        cache_control={"type": "ephemeral"},
        messages=messages,
        fallback_credit_token=token or anthropic.omit,
        betas=["fallback-credit-2026-07-01"],
    )
```

Here `client` is `anthropic.Anthropic()`.